**Q: I've seen sensitivity grids that just approximate around the base price or leave me a note to finish them by hand. What does the dcf-model skill demand of each cell?**

The dcf-model skill, from Anthropic's financial-services repository, forbids both. It tells Claude that every data cell needs a working formula that takes the row header value (for example, WACC = 9.0%) and the column header value (for example, Terminal Growth = 3.0%), recalculates the full discounted cash flow with those assumptions, and returns the implied share price.

Claude is to generate these formulas with a Python loop. Linear approximation shortcuts, placeholder text and notes about manual steps are ruled out, as is leaving cells empty because "it's complex". The tables must be fully functional when the user opens the file.